**Trimming early turns: two ways to handle the remaining thinking**

An agent that cuts its oldest turns, or swaps them for a summary it wrote, changes the history in front of the `thinking` blocks in the turns that stay. The Claude API's preserved-thinking check compares that history. One option is to delete the kept turns' thinking before sending. The other is to send `prefix_mismatch_behavior: "drop_block"` with beta `thinking-binding-controls-2026-08-01`, which counts as a planned drop after your own summary, unlike masking a recurring edit.